**Q: My understanding is that the `/ai-inventory` skill in ai-governance-legal treats workplace emotion recognition as prohibited with no carve-outs at all. Correct?**

Not quite. The skill's summary of EU AI Act Article 5 lists emotion recognition in the workplace or education as prohibited, but it notes medical and safety exceptions. Two biometric practices appear in the same list. One is real-time remote biometric ID in publicly accessible spaces for law enforcement, which has narrow exceptions. The other is biometric categorization that infers race, political opinions, union membership, religious or philosophical beliefs, sex life or sexual orientation. The skill presents all of these as summaries rather than definitive text, under the tag `[verify against current AI Act text — Article 5]`.